**Memo to a platform lead: approving Claude Opus 5.6 in Microsoft Foundry**

You asked what must be settled before our document-analysis service moves from Claude Opus 5.5 to Claude Opus 5.6. There are four items.

*Availability.* Anthropic launched Claude Opus 5.6 (`claude-opus-5-6`) on December 21, 2026, for long-running agentic coding and knowledge work. Claude in Microsoft Foundry carried it at launch. So did the Claude API, Amazon Bedrock (`bedrock-runtime`), Claude Platform on AWS, and both the Anthropic managed and Google managed versions of Claude Models on Google Cloud. Claude Sonnet 5.6 arrived on the same six platforms that day.

*Price and retention.* The announced price was $4 USD per MTok (million tokens) of input and $20 USD per MTok of output. The model requires 30-day data retention unless an organization is eligible to use it with zero data retention (ZDR). Anthropic told ZDR users and cloud platform users to check that they meet this requirement, and we run on a cloud platform.

*Compatibility.* The launch notes warned that Claude Opus 5.5 code can break on Claude Opus 5.6. Their example was code that edits a conversation's system prompt, tools, or earlier messages. Our service rewrites earlier messages between turns, so the team should complete the Claude Opus 5.6 migration checklist first.

*Schema failures.* Our extraction step uses structured outputs, which hold a response to a schema that we supply. The same release introduced the stop reason `schema_enforcement_failed`. On models later than Claude 5.5, a response with structured outputs or strict tool calls can, in rare cases, end with it, which means the output didn't match the schema. We need a handler for that value and an updated SDK before the switch.